A wedding caterer named Anselm is working out a menu in one long chat with Claude. At the start he pasted the guest count, the allergy list and the budget. Worried that Claude will lose track, he pastes the whole block again with every new question, so each message is much longer than it needs to be.

The repetition is unnecessary. Claude remembers context from earlier in the same conversation, and all users can rely on this within a single chat. Anselm can refer back to the information with a phrase like "As mentioned earlier" and build on it: "As mentioned earlier, four guests avoid nuts, so suggest two desserts." Since message length affects usage limits, shorter messages help him. Reaching across separate chats is different, because searching past conversations is available on paid plans (Pro, Max, Ultra, Team and Enterprise).